**Q: How do I pull, sync or remove call history for a single Zoom Phone user?**

Three per-user call history endpoints exist in the Zoom Phone API, all under `/phone/users/{userId}/call_history`. A GET on that path gets the user's call history (`phoneUserCallHistory`). A GET on `/phone/users/{userId}/call_history/sync` syncs the user's call history (`syncUserCallHistory`). A DELETE on `/phone/users/{userId}/call_history/{callLogId}` deletes a user's call history (`deleteUserCallHistory`), with the record identified by a parameter named `callLogId`.

The partner-built Zoom plugin in Anthropic's knowledge-work-plugins repository lists these under the Call Logs tag of its Phone API reference, which uses `https://api.zoom.us/v2` as the base URL.